# Troubleshooting MCP Inspector connections

These entries cover common surprises when testing Model Context Protocol servers with the MCP Inspector (`mcp-inspector`).

**A stdio server will not connect and nothing explains why.** Open the Console tab first. In the web UI it is labeled **Console**, and in the terminal UI (TUI) the `o` key opens it. The spawned server's `stderr` appears there, and most stdio servers write their diagnostics to that stream.

**The server ignores a flag such as `--verbose`.** The Inspector consumed it. Server arguments must follow a `--` separator:

```bash
mcp-inspector node build/index.js -- --verbose --config /etc/myserver.conf
```

**An HTTP server answers `401`.** For a protected server this is the expected first step. Nothing has to be configured beforehand, because a `401` prompts the Inspector to run the OAuth flow and try the connection again.

**An HTTP server does not show 2026-07-28 behavior.** The protocol era is probably still at its default, `legacy`. Switch it to `modern` or `auto` in Server Settings, or set `protocolEra` in the catalog file (the Inspector's writable server list). When the target is ad hoc, give the era at launch:

```bash
mcp-inspector --server-url https://api.example.com/mcp --transport http \
  --protocol-era modern
```

**The CLI reports no app for a tool that should have one.** MCP Apps are tools that carry a UI widget, and some servers reveal them only to clients that can handle apps. The CLI cannot render an app, so by default it does not claim support. Adding `--advertise-apps` makes it claim MCP Apps support at `initialize`:

```bash
mcp-inspector --cli --transport http --server-url https://example.com/mcp \
  --method tools/call --tool-name <tool> --app-info --advertise-apps
```